While reviewing a pull request, a senior developer at a publishing house sees a block that reads a Slack channel where Claude works. He wants to check which fields a teammate may write in the block and which ones only come back afterwards.

The block uses the `anthropic_beta_claude_tag_slack_channel` data source of the Anthropic Terraform provider (public beta), which reads a Slack channel set up for Claude Tag. It has four arguments, all optional:

- `betas`, a list of extra `anthropic-beta` header values
- `find_one_by`, a lookup by Slack's own identifiers
- `id`, the channel's identifier
- `include_inherited`, a boolean

Five attributes are read-only: `created_at`, `settings`, `slack`, `sources` and `updated_at`. If the teammate tried to assign `settings` or `slack` in the block, the reviewer would flag it, because those values are returned by the data source and are not arguments.